Participants keep asking a study coordinator whether they may go on taking their blood pressure pills, a drugstore painkiller or a daily multivitamin. She wants the next protocol to settle such questions in writing. The clinical-trial-protocol skill in Anthropic's anthropics/healthcare repository handles them in protocol Section 6.6, Concomitant Therapy, meaning other medications taken during the study, with a target length of 50 lines.

Among allowed medications the skill lists standard of care for the underlying disease, supportive care, and medications for comorbidities (a participant's other conditions). Rescue therapies for breakthrough symptoms are listed as well. Over-the-counter medications are generally permitted unless contraindicated. Vitamins and supplements are generally permitted too, but they must be documented. For the coordinator, this means the multivitamin is usually fine and gets recorded, while the painkiller depends on whether it is contraindicated.